The `tokenVersion` value in the `tunnel` block of Anthropic's MCP tunnel Helm chart (Claude Platform, research preview) is a counter written as a quoted string, such as `"1"`. In a deployment that uses programmatic access, incrementing it rotates the tunnel token. Editing `values.yaml` alone changes nothing in the cluster; the rotation happens on the next upgrade of the release.

```yaml
tunnel:
  tokenVersion: "1"
```